To shorten the time during which a Claude Platform credential stays usable, give the API key a short expiration or replace keys with the short-lived tokens of Workload Identity Federation. Restricting network addresses won't do this job: IP allowlisting, a beta feature, limits the places a key can be used from but leaves its lifetime unchanged, which is why it is less safe when used by itself.